**Code review: a Compose service for the MCP Gateway**

A teammate submitted this service for MCP Tunnels (private beta), which lets Claude reach MCP servers in a private network. The MCP Gateway is the Anthropic-provided container that routes each request to the right server.

```yaml
mcp-gateway:
  image: us-docker.pkg.dev/anthropic-public-registry/images/mcp-gateway@sha256:62ddf0897778c80997ca789189a8a0bd63df241659d661ff9d5b0e06b5ee1dcd
  volumes:
    - ./config/mcp-gateway.yaml:/etc/mcp-gateway/config.yaml:ro
    - ./tunnel-data:/data:ro
  restart: unless-stopped
  stop_grace_period: 10s
```

**Approved.** The image is pinned by SHA256 digest. Keep it that way, and still apply gateway updates promptly.

**Restore the hardening.** The reference deployment runs as non-root UID 65532 with a read-only filesystem, no privilege escalation and every Linux capability dropped. Its `stop_grace_period` should also match `shutdown_timeout` in the gateway config, which is `30s` here.

```yaml
  user: "65532:65532"
  read_only: true
  security_opt:
    - no-new-privileges:true
  cap_drop:
    - ALL
  stop_grace_period: 30s
```

**Gateway config.** The submitted `config/mcp-gateway.yaml` has the expected `listen_addr: ":8080"`, `log_level`, `shutdown_timeout: 30s`, `tls.cert_file: /data/tls.crt` and `tls.key_file: /data/tls.key`. With `tunnel_domain: abcd1234.tunnel.anthropic.com` set, the route `docs: http://docs-mcp.internal:8080` correctly uses a prefix as its key. The ingress entry `service: http://mcp-gateway:8080` in `config/cloudflared-config.yaml` is right too. Please shrink `upstream.allowed_ips` from `10.0.0.0/8` to the smallest CIDR ranges that cover our MCP servers.

**Second host.** Copying `mcp-gateway/` to another VM works, because replicas share the tunnel token and certificates. Start each one with `export TUNNEL_TOKEN=$(sudo cat tunnel-data/tunnel-token)` followed by `docker compose up -d`. The `tunnel-data/` directory contains `ca.key` and the token, so consider moving both to secure storage, and give the directory appropriate file permissions, encryption at rest and secrets management.

**Before merge.** Add alerts for log warnings, errors and unusual patterns, schedule certificate rotation, limit the gateway and cloudflared to the network access they require, and have each MCP server expose only necessary functionality.